An iOS team lead, Noah, connects over SSH to the office Mac that builds his app and signs in to Claude Code there. Later he notices a readable file at `~/.claude/.credentials.json` and wonders why it exists. A colleague's Console login on that Mac fails outright.

On macOS, Claude Code saves credentials to the login Keychain, the system's encrypted credential store. The Keychain can reject the write, for example when it is locked in an SSH session or when its password is out of sync with the account password. Claude Code then saves the login to the plaintext `~/.claude/.credentials.json` file instead, which explains what Noah found.

The colleague's failure fits the same cause: a Console login that creates an API key fails until the Keychain is writable again.